# Operations Q&A: Running the Message Batches API in a Team Workspace

The Message Batches API is the Claude Platform feature that processes large sets of Messages API requests asynchronously. These are questions that operators commonly raise.

**Where can we use it, and with which models?**
It is stable on the Claude API, on Claude Platform on AWS, and on Claude Models on Google Cloud (Anthropic managed). All active Claude models support it.

**Which batches can our requests see?**
Visibility follows the Workspace in the Claude Console. All batches created within the Workspace that a request runs in, together with their results, can be viewed by that request.

**Our Workspace spent a little more than its limit. How?**
Batches run with high throughput and concurrent processing, so they might slightly overshoot the spend limit set in the Claude Console for the Workspace.

**Why did more requests than usual expire?**
Processing might be slowed according to current demand and your request volume. When that happens, more requests can reach the 24-hour mark and expire. Separately, rate limits govern both the Batches API HTTP requests you send and the number of requests within a batch waiting to be processed.

**How big can one batch be?**
The ceiling is 100,000 Message requests or 256 MB. A batch is full as soon as it hits either number.

**A batch from last month is visible, but we can't download its results. Is that a fault?**
No. Results stay available for 29 days after the batch is created. Beyond that point the batch can be viewed, but the download is gone.

**Which cache duration suits batches with shared context?**
Consider the 1-hour cache duration for prompt caching. Processing can run past 5 minutes, and the 1-hour setting improves cache hit rates.